Priya runs marketing operations and asked Claude in a Slack channel to pull figures from her email and calendar for a campaign recap. She approved the request once and expected a stream of pop-ups, one for each search or lookup Claude made. None came, and she wondered whether something was broken.

Nothing was. In Claude Tag, personal connectors are the tools a member adds to their own claude.ai account, such as email or a calendar. Once a member has allowed a channel task to use them, with either **Allow** or **Allow with review**, Claude doesn't ask about every tool it uses. The permission on each individual tool decides what Claude does with it in the channel thread: **Always allow**, **Needs approval**, **Always ask** or **Blocked**. If Priya wants different behavior for one tool, its permission is what needs changing.